**Listing memory versions on Amazon Bedrock should give me the text of each memory, right? Every `content` I get is `null`, so I assume something is broken.**

Nothing is broken. For Managed Agents memory stores on Amazon Bedrock (beta), the `view` query parameter decides whether a `memory` or `memory_version` in the response includes its `content`. The default depends on the operation: `full` on retrieve operations, and `basic` on list, create and update operations. List Memory Versions is a list operation, so it uses `basic` and returns `content` as `null` until you ask for more:

```
GET /anthropic/v1/memory_stores/{memory_store_id}/memory_versions?view=full
```

With `full`, a list page holds at most 20 items. Versions that record a deletion, and redacted versions, keep `content` as `null` even under `full`.